Daniel maintains internal tooling at a marketing agency. He packaged some skills, hooks and an MCP server for the engineers, who work in Claude Code. Now the account managers, who use claude.ai and Cowork, are asking for the same thing, and he is bracing himself to build a second package.

He can keep the folder he has. A plugin built for Claude Code, meaning a directory of components with a `plugin.json` manifest, also installs on claude.ai and in Cowork. There is one caveat: those products use a different subset of the plugin's components. Daniel therefore shouldn't promise the account managers that everything the engineers have will carry over. He should first check which of his components claude.ai and Cowork support.